**The investigation memo skill in the Employment Counsel plugin**

Anthropic's claude-for-legal repository on GitHub contains a plugin called Employment Counsel, identified as `employment-legal`, which supports in-house employment law workflows such as hiring review, termination review and policy drafting. One of its skills, `/employment-legal:investigation-memo`, produces the privileged investigation memo. It works from the investigation log and does one of two jobs. It writes the first cut of the memo, or it revises a draft that already exists after new data has been added.

The skill's description names two moments for using it, and they match those two jobs. The first comes when an investigation has advanced far enough that a first version of the memo can be written. The second comes later, when additional data has been entered and the existing draft needs to be brought up to date.

Little of the method is written into the skill itself. Its first instruction directs Claude to load a separate reference skill named `internal-investigation` and to run that skill's Mode 4, which is labeled "Draft or update memo." Three things live in the reference skill: the detailed structure of the memo, the framework for assessing credibility, and the rules for updating a draft. Claude is told to load `internal-investigation` before doing any substantive work.

The plugin's README sets a limit that covers this memo along with everything else the plugin writes: every output is a draft for attorney review and not a legal conclusion. A lawyer reviews, verifies and decides.